**Looser MCP tool schemas are still enforced**

Type checks, value constraints and required-field checks still apply to every Model Context Protocol (MCP) tool call, however expressive the schema has become. Arguments going into a tool and results coming out are both compared with what the tool declared, whether the schema is a plain object definition or uses composition keywords such as `oneOf`. The obligation is a MUST for implementations in the security guidance of SEP-2106, the proposal created 2026-01-06 (Final status) that admits the whole JSON Schema 2020-12 vocabulary.